While tidying proxy rules, a university systems administrator finds that the list of approved Claude organizations is spread over three header lines. The third holds only a few IDs, so he plans to move them and switch that rule off. He also notices the rules are set to "add if missing."

Both points matter for Tenant Restrictions, the feature that limits a network to approved Claude organizations on Enterprise plans and in Console. The suffix `;n=3` declares three header lines, and the proxy must send each declared slot on the request:

```
anthropic-allowed-org-ids: <org-uuid>,<org-uuid>,...;n=3
anthropic-allowed-org-ids1: <org-uuid>,<org-uuid>,...
anthropic-allowed-org-ids2: <org-uuid>,<org-uuid>,...
```

Removing the third line while `;n=3` remains makes requests fail with a 400 status. He should also change the rules so that the proxy overwrites these headers on every request instead of adding them only when absent.